Porting Claude Managed Agents (beta) vault code from the Python SDK to another language means adjusting field casing. The MCP server address needs the most care: Go calls it `MCPServerURL`, C# `McpServerUrl`, PHP `mcpServerURL` and Java `mcpServerUrl`, all standing for `mcp_server_url`. Three other fields pair the languages up. C# and Go start with a capital, as in `DisplayName`, `SecretName` and `AllowedHosts`; Java and PHP start lowercase, as in `displayName`, `secretName` and `allowedHosts`. These correspond to `display_name`, `secret_name` and `allowed_hosts`.